`content_analysis`, `interactions` and `scorecards` are three path segments under `/zra/conversations/{conversationId}/` in the Zoom Revenue Accelerator API, and each returns data about one conversation through a GET request. The Zoom plugin's `revenue-accelerator.md` reference lists them with the operation IDs `getConversationContentAnalysisById`, `getConversationInteraction` and `getConversationScorecardsById`, in that order:

```
GET /zra/conversations/{conversationId}/content_analysis
GET /zra/conversations/{conversationId}/interactions
GET /zra/conversations/{conversationId}/scorecards
```